A nonprofit license for Claude came to Montgomery County Food Bank after one employee noticed how fast capability was rising at the arrival of Claude Opus 4 and raised it with Scott Burns, the President and CEO. The employee compared the experience to having a coworker who could hear the food bank's mission explained and not need it explained again. That early adopter, named in the Claude customer case study, was Marketing and Communications Manager Jay Martin.